For offline tests, an engineer on a board-game rules chatbot builds a fake token server that returns the same seven fields to every call. The tests pass, but they hide cases that real traffic will produce.

The fake should copy how Claude Platform OAuth (a Beta Service that can change) answers for a `billing:attribution` connection. Four fields come back on both the `authorization_code` and `refresh_token` grants: `access_token`, `token_type` (`Bearer`), `expires_in` (seconds, at most `3600`), and `scope` (always `workspace:inference`).

The other three depend on the case:

- `connection_id`, for example `ocon_01HV9Z`, comes only from the `authorization_code` grant.
- `refresh_token` is returned only when the customer approved `offline_access`.
- `refresh_token_expires_in` is absent whenever `refresh_token` is.

That calls for three fixtures: a code exchange with `offline_access`, a code exchange without it, and a refresh response with no `connection_id`.